**What did ABC Legal use to get its AI efforts organized?**

ABC Legal used Claude Managed Agents. According to the Claude Resources page, the company moved its AI adoption from scattered experiments to a governed fleet of specialized agents with Claude. The starting point, in that account, was experimentation spread around the organization, and the result was a set of agents that are both specialized and governed. The customer story is titled "How ABC Legal turned every employee into a builder with Claude Managed Agents," and Anthropic lists it in the Law category of the Claude Resources page.